Before launch, a used-book marketplace decides to put its Anthropic-connected bucket in a different Google Cloud project. The original is registered, but no workspace has touched it, and the developer wants to withdraw the registration from a script.

Claude Platform's Admin API can delete the External Storage, Anthropic's record of a bucket for customer-owned storage in Enterprise Frontier Safeguards (beta). The condition is that no workspace has ever used it, in which case its status is `pending_configuration` or `available`. With the Python SDK:

```python
import anthropic

client = anthropic.Anthropic()

deleted = client.beta.organization.external_storage.delete(
    "estrg_01SDCCSbTxrXDpWc1phhtcfK"
)

print(f"id: {deleted.id}")
```

Anthropic removes the record at once. The bucket and Anthropic's grants are left in the old project. Deleting and registering again is also how to change a `provider_config` field, such as `project_number`, before any workspace uses the bucket.